**Under what conditions does `dispatcher.retentionDays` start counting over after I pause an agent? I paused one for about two minutes.**

On a Kubernetes deployment of self-hosted Claude Managed Agents, the days of `dispatcher.retentionDays` restart from zero only if the dispatcher recorded the pause. Two things govern that. The dispatcher checks every 5 minutes, and it records a pause only while `dispatcher.retentionDays` is above `0`.

A two-minute pause is shorter than the interval between checks, so don't assume it was recorded. Without a recorded pause, the count doesn't restart, and a session past its idle limit can lose `/workspace` soon after the unpause. If you aren't on the latest release, also check whether this setting can delete files during a pause.